Kwame leads a small team at a photo-printing company and is reviewing a pull request. A colleague pasted in Anthropic's example server so that customers can send pictures from Claude, and marked it ready to ship. Kwame wants to know how much is still missing.

Anthropic's TypeScript and Python SDK samples for file uploads, built on the experimental MCP extension `io.modelcontextprotocol/files`, do four things. They advertise the extension, require sign-in, read what a call declares, and answer the first call of an upload, which is the call that the server answers with a place to send the file.

They leave out the server's other tools and the handling of empty files. They also omit the checks of the user's permissions, the quota, the file's type, and its size. The team has to write all of those, so the pasted code is a starting point.